The Claude Code 2.1.345 changelog recorded two breaking self-hosted runner changes that date from version 2.1.283. First, text that a wrapper passes with `--system-prompt` or `--append-system-prompt` is added to the server's prompt; to replace the server's prompt, the wrapper uses the flag's `-file` form. Second, Anthropic-managed git running behind a proxy that inspects TLS needs `GIT_SSL_CAINFO` set to that proxy's CA file, because `GIT_SSL_NO_VERIFY` may no longer be enough.